A language-tutoring app holds many separate lessons with each learner through the Claude API. Its developer wants Anthropic to recognize which learner a request is for, and her first sketch registers the learner afresh at the start of every lesson.

With Claude Platform user profiles, the pattern is simpler. A user profile lets Anthropic tell one end customer's requests apart from everyone else's, and it is created once for each end customer, not per lesson or per request. She calls `POST /v1/user_profiles` once for a learner, stores the returned ID with the learner's account, and sends that same ID on every request she makes for that learner.

Anthropic assigns the ID, which begins with `uprof_`. It is opaque and holds none of the details she provides, so a name or metadata added to the profile does not appear in the ID.